Raj runs the network firewall at a logistics company. His rules recognize approved programs by how they open encrypted connections. After some developers update Claude Code, its connections to several outside servers are blocked.

His rules use JA4 fingerprints, which reflect a client's TLS handshake. Claude Code 2.1.359, released January 5, 2027, removed ML-DSA-44 from its TLS handshakes with most non-Anthropic servers, and that changed the JA4 fingerprint for those connections. Raj's allow rule listed only the earlier fingerprint, so the new handshakes didn't match.

The fix has two parts: add the new fingerprint to the JA4 firewall rules, and keep the old one. Raj had been about to overwrite the old entry. The change covered most non-Anthropic servers, not every connection, so he leaves the old fingerprint in place and lists the new one beside it.